**Plan says a grant "is tainted, so must be replaced." OK to type yes?**

Don't apply that plan. In the Google Cloud Terraform setup for customer-owned storage, part of Enterprise Frontier Safeguards (beta), changing what the setup file created can cost you data or end Anthropic's access to your bucket.

First check whether the grant is actually present in Google Cloud, because the fix depends on it. If the grant is there, run `terraform untaint` with the grant's address. If it isn't there, run `terraform state rm` with its address and then apply again. Also avoid running `terraform taint` or `terraform apply -replace=...` on any grant from this file.